**Comparison: nav-tieout and statement-auditor**

The Statement Auditor plugin, which appears in the Claude marketplace on claude.com, audits pre-generated LP (limited partner) statements ahead of distribution. Two of its components check statements against the fund's NAV (net asset value) pack: nav-tieout and statement-auditor. Their marketplace descriptions overlap in reference and timing, and they differ in the unit of work and in how the check is described.

| | nav-tieout | statement-auditor |
|---|---|---|
| Unit of work | An LP statement | A batch of pre-generated LP capital-account statements |
| Reference | The fund's NAV pack | The fund NAV pack |
| Check described | Recomputes the LP's capital account from the NAV components | Ties out balances, allocations and fees |
| What is flagged | Any line that doesn't agree | Discrepancies |
| Timing | Before LP statements are distributed | Before distribution, as the final check |

With nav-tieout, the method is recomputation. The component rebuilds the LP's capital account from the components of the NAV and flags any line of the statement that doesn't agree with the result. The listing describes it in terms of one LP and one statement.

The statement-auditor component is described at the level of a batch. It audits the group of capital-account statements against the NAV pack, ties out their balances, allocations and fees, and flags discrepancies. Both components belong before distribution, and statement-auditor is the one whose description carries the instruction to use it as the final check.